**Q: My Claude Code hook calls a script that lives in our repo. How do I point to it so the path holds up when Claude is working in a different folder?**

Use the `CLAUDE_PROJECT_DIR` environment variable in the hook's command. A hook is a command that Claude Code runs at a chosen event, and `CLAUDE_PROJECT_DIR` lets that command reference scripts stored in your project. Build the script's path from the variable, and the command works regardless of Claude's current working directory.

This pairs well with project-level hooks in `.claude/settings.json`. That file can be checked into the repo so that the entire team receives the same hooks, and the scripts those hooks call can be stored in the project too.